On create or update, a Claude Managed Agents (beta) scheduled deployment accepts `async_tools` as `{"type": "enabled"}` to run its sessions with async tools, or `{"type": "disabled"}` to turn them off. Passing `null` is rejected with a 400 error. Sessions copy the value at the moment they start, which means a change shows up from the next run. Async tools can add runtime and token costs to every run. In Python:

```python
client.beta.deployments.update(
    deployment.id,
    async_tools={"type": "enabled"},
)
```